Maia is the AI assistant that Matillion, a data integration company, built on Claude. A user describes in plain English what they need, and Maia builds a production-ready data pipeline. Anthropic's Matillion case study says this opens up self-service for non-engineers: business analysts can build data infrastructure that previously required specialized engineering expertise.